**Gateway address in Claude Desktop SSH sessions**

The gateway address used in an SSH session from the Claude desktop app must be one the remote machine can reach. With a gateway configuration, the remote machine connects to the LLM gateway (the organization's proxy to the model provider) itself. A gateway at `localhost` on your own computer therefore doesn't work for SSH sessions, which require Claude Desktop v1.40609.0 or later. As an alternative, run the Claude Code CLI on the remote host, with `ANTHROPIC_BASE_URL` and the gateway credential set there.